Suppose `primes.py` contains a syntax error and a developer wants claude-opus-5-6 to examine and repair it. With the Anthropic Python SDK, the developer creates a client and sends the question through the Messages API, allowing 1024 output tokens:

```python
client = anthropic.Anthropic()

response = client.messages.create(
    model="claude-opus-5-6",
    max_tokens=1024,
    tools=[{
        "type": "text_editor_20250728",
        "name": "str_replace_based_edit_tool",
        "max_characters": 10000,
    }],
    messages=[{
        "role": "user",
        "content": "There's a syntax error in my primes.py file. Can you help me fix it?",
    }],
)
```

The single `tools` entry is the text editor tool, with its optional truncation length for viewing large files set to 10000.